Every Fable model, every Mythos model and one Opus model: that is what drops off the list when a Messages API application that adds system instructions mid-conversation moves between the two Microsoft Foundry hosting options. Claude Fable 5, 5.1 and 5.2, Claude Mythos 5, 5.1 and 5.2, and Claude Opus 5.6 support mid-conversation system messages on Microsoft Foundry (hosted on Anthropic). None of those seven is listed for the feature on Microsoft Foundry (hosted on Azure).